Investigating a material variance begins with its size in dollars and percent and with its direction, favorable or unfavorable. Next comes a breakdown into drivers, followed by a narrative on the business reason. The reviewer then judges whether the movement is temporary or marks a change in trend, and finally records required actions, which may be further investigation, a forecast update or a process change. Claude is directed through this six-step sequence by the financial-statements skill in the finance plugin of anthropics/knowledge-work-plugins, Anthropic's repository.